A help-desk technician gets a ticket after rolling out an update to Claude Desktop. A developer reports that an old coding conversation looks different and that the display option she had picked is no longer in the list.

She had been using Summary, one of the transcript view modes in the Code tab, which control how much detail the chat shows. Summary is listed only in Claude Desktop versions before 1.46388.1. Once the app is updated, a session that was still set to Summary opens in Normal, which explains the changed look.

The technician can tell her that Normal shows full text responses with tool calls collapsed into summaries. The other modes are Verbose and Thinking, the latter listed only after Claude has produced thinking in that session. **Ctrl+O** cycles through them on macOS or Windows.